**`"Read"`, `"Grep"`, and `"Glob"` rules and the Chat sandbox (Claude Desktop on 3P)**

A rule for `"Read"`, `"Grep"`, or `"Glob"` hides project folders from the advanced file analysis sandbox, where Claude runs code in Chat in Claude Desktop on third-party (3P). It affects any conversation that starts while the rule is set. The rule counts in three places: in `disabledBuiltinTools`, in `builtinToolPolicy` with a value other than `"allow"`, or as a deny or ask rule in Claude Code's own managed settings on the device.